**Who can deploy `managed-mcp.json`**

`managed-mcp.json`, the file that sets a fixed list of MCP servers for Claude Code, can be deployed by any process able to write to a system path with administrator privileges. Across a fleet, device management tooling usually does it. Typical choices are Jamf or a configuration profile on macOS, Group Policy or Intune on Windows, and the fleet management tool of your choice on Linux.